**Updating Windows security rules for the Claude Code helper**

Ngozi manages endpoint security for an engineering firm's Windows PCs. One of her Microsoft Defender rules trusts the `claude.exe` helper by its signing certificate, and she is reviewing her rules before a Claude Desktop update goes out.

That rule needs attention. Claude Desktop v2.42304.0 (2026-10-15) changed the certificate that signs the bundled Claude Code helper, `claude.exe`, on Windows. The helper moved to the renewed certificate that the app and its installer have used since v2.37337.1.

Rules that hold the certificate itself, such as a Microsoft Defender certificate indicator, need the new certificate added beside the old one. Ngozi therefore adds the renewed certificate and leaves the old one in place rather than replacing it.